Claude for Microsoft 365 adds Anthropic's assistant Claude to four apps: Excel, PowerPoint, Word and Outlook. Claude appears there as a sidebar, so a user can analyze, draft and edit inside the document that is already open. Context can also be carried from one of these apps to the next.